A freelance developer has been hired to speed up a client's agent, which sends its whole history to Claude on every call. She wants to know what has to change in the request code so that only the latest messages go out.

The change uses message threads, which Anthropic released in public beta for the Messages API on November 2, 2026. She adds the `thread` parameter to the Messages API requests. The first request still includes the full conversation, and it starts a thread. Each request after that includes two things: the new messages and the ID of the previous response. Her code therefore needs to keep the ID from each response and pass it along with the next turn. She should also keep the full conversation available, because a thread expires 5 minutes after its last request and the client then resends everything to start a new one.